# Who supplies `type`? A conceptual overview for API version 2026-10-21

Many Claude Managed Agents objects carry a required `type` field with exactly one legal value. That value is still present in the JSON under API version 2026-10-21. What changed is which party writes it: SDK classes now provide it, while raw arrays and hashes still depend on the developer.

**Java builders supply it.** In Java SDK v3 the field is a `JsonValue` set by the builder, so `.type(BetaManagedAgentsTextBlock.Type.TEXT)` comes out of the chain:

```java
BetaManagedAgentsTextBlock.builder().text("Hello Claude!").build();
```

With `text` as the sole remaining required field, `BetaManagedAgentsTextBlock.of("Hello Claude!")` is available as a shortcut. A class that required nothing except `type` ends up with a bare builder, `BetaManagedAgentsAlwaysAllowPolicy.builder().build()`. Such a class has lost `of(type)`, and union overloads that took the enum, like `ofAlwaysAllow(type)`, went with it.

Nearly all the affected Java fields are the `type` of classes under `com.anthropic.models.beta`: `sessions`, `agents`, `vaults`, `environments`, `deployments`, `deploymentruns`, `memorystores`, `dreams` and `userprofiles`. They now follow the pattern of `TextBlockParam`. An optional `type`, as on `BetaManagedAgentsBashToolConfigParams`, continues to be an enum.

**PHP and Ruby classes supply it.** The PHP `with()` method does not accept `type` at all in the SDK for this API version. Ruby SDK v2 gives the keyword a default on model instances:

```ruby
Anthropic::Beta::Sessions::BetaManagedAgentsTextBlock.new(text: "Hello Claude!")
```

**You supply it in arrays and hashes.** A request written as a PHP array or a Ruby hash is untouched by the upgrade, and its `type` entry remains mandatory, as in the Ruby hash `{type: "text", text: "Hello Claude!"}`.